Mei has sorted her retail company's roles into light, standard and power usage levels for Claude Enterprise, but the cells where the amounts go are still blank. A colleague suggests picking round numbers and telling teams to aim for them.

Those levels are consumption tiers, which keep spend caps consistent by role type, and their numbers should come from evidence. Mei should take each figure from her organization's own usage history, or from the account team's sizing guidance if she has an account team. She records the date she set it and treats it as an opening number to adjust against actual usage, not a target.

Two things bound whatever she lands on. One is the organization ceiling, the monthly total that the budget owner holds. The other is the surfaces each group actually gets, since Claude Code and Cowork consume more per session than chat.